**We parse the Claude API stream ourselves and serialize with our own schema. What could that do to replayed thinking?**

It can break the chain check, the part of preserved thinking that ties each `thinking` block to the one before it. Audit your code for four habits: a hand-rolled stream parser that loses the `signature_delta`, a serializer that drops block types it doesn't recognize, a serializer that skips empty `thinking` blocks, and a filter on `type == "thinking"`. Any of them leads to kind `predecessor_missing` or `predecessor_reordered`.

One near relative fails differently. If the serializer keeps the block but leaves out its empty `thinking` field, the request gets a 400 instead. Empty thinking blocks therefore need to be stored and replayed with that field still present.